Allowlisting a Git host for Claude Code's sandbox lets a sandboxed command send data to other repositories on that host too, and the same holds for any other host on the allowlist. Approving a plugin, an MCP server, or a hook adds something that runs outside the sandbox. Both cases fall under "Anything you later allow," one of the gaps that the HIPAA settings example README in the anthropics/claude-code repository lists for its example files.